# Component View and Client View in the Zoom Meeting SDK for Web: A Comparison

The Zoom plugin, a partner-built Claude plugin in the anthropics/knowledge-work-plugins repository, includes a reference on the Zoom Meeting SDK for Web. It describes the SDK as a way to embed the full Zoom meeting experience into a web application, with two view options: Component View and Client View.

| | Component View | Client View |
|---|---|---|
| What it provides | Flexible, embeddable UI components | Full-page Zoom meeting experience |
| Suited to | Custom layouts, React/Vue integration | Quick integration, standard Zoom UI |
| Object used in code | `ZoomMtgEmbedded` | `ZoomMtg` |
| Available from the CDN | No, use npm | Yes |

Component View is the one the reference marks as recommended. It is installed with a single command:

```bash
npm install @zoom/meetingsdk
```

The delivery channel limits the choice of view. Zoom's CDN supplies `ZoomMtg` only, so a project that loads the SDK from the CDN gets Client View, and a project that wants `ZoomMtgEmbedded` has to take it from npm.

Three implementation approaches are listed, and they divide unevenly between the views. One uses Component View: the Components approach, built on React, TypeScript and Vite, runs on port 3000 and is best for modern, flexible integration. The other two use Client View and share port 9999. Local combines React, Webpack and NPM for a traditional npm-based setup, while CDN uses vanilla JS with the CDN and is the simple option that needs no build tools.

Using npm therefore does not settle which view an application shows, since the Local approach is npm-based and still presents Client View.